Rosa runs IT for a mid-sized publisher and has been emailing setup instructions so that each developer adds the company's remote search server to Claude Code by hand. Half of them mistype the address, and she wants the server simply to be there for everyone.

The setting `managedMcpServers` fits: it provides remote MCP servers to every user from managed settings, the settings an organization deploys. It requires Claude Code v2.1.259 or later.

```json
{
  "managedMcpServers": {
    "search": {
      "type": "http",
      "url": "https://search.example.com/mcp"
    }
  }
}
```

Developers keep whatever servers they add themselves. They can switch off a server Rosa provides, but they cannot edit or remove it. She should know that the Claude Desktop app doesn't pick up the key in Cowork sessions, or in its Code tab on a third-party deployment.